**Why the chat bubble only says "I'll fetch it"**

A book-club app lets members paste a review link and ask Claude for discussion questions. The developer displays the first item of the reply, so members see an announcement and nothing else.

A Messages API response that uses the web fetch tool holds several blocks in `content`. In Anthropic's example response they run in this order: a text block with Claude's decision to fetch, a `server_tool_use` block named `web_fetch` with the `url` in its `input`, a `web_fetch_tool_result` block, and then the analysis as text blocks. Abridged:

```json
[
  { "type": "text", "text": "I'll fetch the content from the article to analyze it." },
  { "type": "server_tool_use", "id": "srvtoolu_01", "name": "web_fetch",
    "input": { "url": "https://example.com/article" } },
  { "type": "web_fetch_tool_result", "tool_use_id": "srvtoolu_01" },
  { "type": "text", "text": "Based on the article, " }
]
```

The result's `tool_use_id` matches the request's `id`. The app should render the text blocks after the result, which carry citations when those are enabled.